A library's Claude-based book recommender answers too slowly, so its developer picks speed as the aim. The eval also records relevance and cost, and he wonders what happens to those while he iterates.

In the `/claude-api hillclimb` workflow, which changes a Claude app and reruns a fixed eval round by round, the chosen goal fixes three things for the whole loop. It sets the primary target for the analyzer, which reads transcripts and proposes changes each round. It sets the metric in which the stopping condition is phrased. And it sets the guardrails.

With latency as the goal, the analyzer looks for ways to cut latency, and the rule for stopping is stated in terms of latency. Relevance, cost and every other recorded metric become constraints that must not regress outside noise, rather than numbers to improve.